**Q: Now that Claude Duet watches my inbox in real time, can I count on it to catch every urgent email the second it lands?**

It doesn't watch in real time. During the research preview, Claude Duet looks at your connected accounts at set intervals, which means an urgent message can come in after one check and before the next. It can also get things wrong. Two examples are misreading an email thread and misjudging which item is really urgent. For that reason, read through its drafts and look over its approval requests before you confirm them.